`UserProfileEnrollEndUserAction` is the action object documented for the Create Action URL endpoint of the Claude API, `POST /v1/user_profiles/{user_profile_id}/action_urls`. With this action, the end-user that the user profile represents enrolls in a program. The object has a `type` field whose value is `"enroll_end_user"`, and it is sent as the `action` parameter in the request body:

```json
{"action": {"type": "enroll_end_user"}}
```